"Check that the key was pasted correctly" is the only advice that a public library's catalogue assistant prints when an agent call is turned away. A volunteer has re-pasted the key four times, and one operation still fails while others go through.

Claude Managed Agents (beta) reports two separate API key problems. When the key is missing or invalid, the response is HTTP 401 with error type `authentication_error`. The fix then lies in how the key is sent, in the `x-api-key` header or as `Authorization: Bearer <key>`, or in the key value itself. When the key doesn't have permission for the operation, the response is HTTP 403 with `permission_error`. Pasting the same key again does nothing for a 403, since the call needs a key that is allowed to perform it. The assistant should print a different hint for each status.